**Code review: a migration estimate for Claude Fable 5.2 (Python SDK)**

A pull request moves a service from `claude-sonnet-4-6` to `claude-fable-5-2`. Its cost estimate relies on a constant that the author recorded earlier by counting the prompt on the old model.

**Comment 1.** Please drop the stored constant. Claude Sonnet 4.6 predates the tokenizer that arrived with Claude Opus 4.7, and counts from such a model should not be reused to estimate costs or context window fit on a Claude Fable or Claude Mythos model. Count with the model ID we intend to ship.

**Comment 2.** The token counting endpoint uses the tokenizer of the `model` passed in, so we can measure the change for our own prompts by counting one request under both IDs:

```python
import anthropic

client = anthropic.Anthropic()

messages = [{"role": "user", "content": "Hello, Claude"}]

for model in ["claude-sonnet-4-6", "claude-fable-5-2"]:
    response = client.messages.count_tokens(
        model=model,
        system="You are a scientist",
        messages=messages,
    )
    print(model, response.json())
```

Substitute our production prompt and compare the two `input_tokens` values.

**Comment 3.** There is no need to extend the loop to every Fable and Mythos version we are considering. Claude Fable 5, 5.1 and 5.2 and Claude Mythos 5, 5.1 and 5.2 all use one tokenizer, so a prompt gives the same total on each.

**Comment 4.** On the worry that a bulk recount will throttle live traffic: token counting and message creation have separate, independent rate limits. Recounting the prompt library draws only on the counting limit and takes nothing from the limits that govern message creation.